**Q: Plan: when my Claude Managed Agents session idles with `requires_action`, I close the stream and handle all the approvals in one batch from that idle event. Sound?**

Change both parts. A `session.status_idle` event with stop reason `requires_action` means the session is waiting on your code, so a client that is tailing events keeps streaming. In PHP that means no `break` when `$event->stopReason->type` equals `requires_action`.

The approvals also belong elsewhere. Each paused call is answered at its own event: when an `agent.tool_use` or `agent.mcp_tool_use` event arrives with `$event->evaluatedPermission === 'ask'`, send an allow or deny confirmation for that event's ID through `$client->beta->sessions->events->send()`. Answer deny if nobody is watching the run. Exit the loop on an idle event only when its stop reason is something else.